Duvo is a software startup based in the EMEA region that builds AI agents for enterprise operations. Its agents run procurement, supply chain, and category management processes for multi-billion-euro retail and consumer packaged goods (CPG) companies. According to Anthropic's case study on the company, the agents work across every system involved in those processes: enterprise resource planning (ERP) systems, supplier portals, spreadsheets, email, and even phone calls.